**POST /v1/organizations/telemetry_destinations: the response**

`POST /v1/organizations/telemetry_destinations` in the Claude API registers an OpenTelemetry destination for an organization and returns a `TelemetryDestination` object. Its `type` is always `"telemetry_destination"`, and its unique `id` has the form `tdst_...`. The remaining fields are `created_at`, `updated_at`, `delivery_health`, `display_name` (null when no name was set), `endpoint_url`, `header_names`, `state`, `traces` and `workspaces`.

```bash
curl https://api.anthropic.com/v1/organizations/telemetry_destinations \
    -H 'Content-Type: application/json' \
    -H 'anthropic-version: 2026-10-21' \
    -H "Authorization: Bearer $ANTHROPIC_API_KEY" \
    -d '{
          "endpoint_url": "https://gateway.example.com",
          "workspaces": {
            "type": "all"
          }
        }'
```